**Q: Am I right that one event in the Zoom Video SDK for Web covers both joining audio and getting muted, at least for my own user?**

Yes. `current-audio-change` fires when local audio state changes, and its `action` takes four values: `join` (joined audio by computer or phone), `leave` (left audio), `muted` and `unmuted`. Two optional fields add detail. `type` is `'computer'` or `'phone'`, and `source` has the type `MutedSource` or `LeaveAudioSource`. Because both are optional, a handler should allow for their absence. The partner-built Zoom plugin for Claude records the payload in its events reference:

```typescript
client.on('current-audio-change', (payload: {
  action: 'join' | 'leave' | 'muted' | 'unmuted';
  type?: 'computer' | 'phone';
  source?: MutedSource | LeaveAudioSource;
}) => {});
```